The incident handbook at a marina-berth booking service has a blank page titled "someone got into Claude's private route to our tools." That route is an MCP tunnel on Claude Platform (research preview), which has a defined breach-response procedure. It applies whenever the tunnel token, the TLS keys or the proxy host is believed compromised. The page should list six steps in this order:

1. Stop the tunnel stack.
2. Detach the upstream MCP servers, the tool servers behind the tunnel.
3. Archive the tunnel, which invalidates its token and detaches its domain.
4. Report the suspected compromise to Anthropic support.
5. Rotate downstream credentials: re-provision a fresh tunnel and rotate OAuth tokens that the affected MCP servers issued.
6. Review logs before restoring service.

A Claude Enterprise customer would follow that product's own compromise steps.